Keeping a way back is a habit at a recipe-translation service, which still holds on to the 0.16.0 archive of its agent server in case a newer release misbehaves. It runs self-hosted Claude Managed Agents on Google Kubernetes Engine (GKE) 1.35 and now has to move its sandboxes from the Agent Sandbox `v1alpha1` API to `v1beta1`.

The first step of that move closes this way back. The step gets GKE to serve both APIs: a cluster earlier than 1.36.3-gke.1767000 is upgraded to that version or to a later 1.36 version. GKE can't return to 1.35 afterwards, and a rollback to release 0.16.0 or earlier needs 1.35.

The team should therefore settle the question before upgrading the cluster. On a GKE version before 1.36.3-gke.1767000, it finishes any Claude Managed Agents upgrade first and moves once it's sure that it will keep the new release.